The environment is the unit of trust in the Cloudflare Containers demo of anthropics/claude-quickstarts. The demo's Worker starts one container for each session it claims from the self-hosted environment's queue. Consequently, anyone who can create a session in the deployer's workspace with that `environment_id` gets a container, and the container runs on the deployer's Cloudflare bill.